**One file on the command line, several resources in the plan**

Passing only `deployments/nightly.md` can also apply an agent, an environment and a skill. That happens when the deployment says `agent: ../agents/summarizer.md` and `environment_id: ../environments/cloud.yaml`, and the agent in turn lists `skills: [../skills/pr-summary]`. Each value is a location relative to the file naming it, written in place of an ID. Referenced items are processed in dependency order, and their IDs are filled in automatically. This is how the Anthropic CLI's `ant apply` wires Managed Agents resources together.

```sh
ant apply deployments/nightly.md
```